A custom tool's `name` must be unique within its agent in Claude Managed Agents (beta). If a self-hosted sandbox worker wraps two MCP servers and both expose a tool called `search`, define the wrapper yourself under a prefixed name and have it call the server's original tool name. The reserved `mcp__` and `ant__` prefixes are not available for this. The declaration below goes on the agent, and the implementation registered with the worker calls `search` on the tickets server:

```json
{
  "type": "custom",
  "name": "tickets_search",
  "description": "Search the internal ticket system.",
  "input_schema": {
    "type": "object",
    "properties": {
      "query": { "type": "string", "description": "The search text" }
    },
    "required": ["query"]
  }
}
```